A product manager at a logistics firm opens the Claude tab in Claude Desktop and finds that a shipment-tracking plugin she used last week no longer loads. Her company runs a third-party (3P) deployment, and the IT team had dropped that plugin from its marketplace list months earlier.

The cause is a change in Claude Desktop v19.28495.1 (2026-12-15). A plugin marketplace lists its plugins in a file named `marketplace.json`. With that release, in 3P deployments, a plugin in the Claude tab stopped loading once its marketplace's `marketplace.json` no longer listed it, matching how Code already behaved. Plugins that administrators had already taken off a list stopped at this update, which explains the timing.

The first thing for IT to check is whether the marketplace's `marketplace.json` still names the plugin, because the Claude tab loads it only while it is listed there.